October 31, 2026 (Pacific Time) is the dividing date for whether Claude starts out remembering a Team or Enterprise member's chats. An organization created before then leaves the feature off until each member enables it. Most organizations created on that date or later, with some exceptions, start it on for every member except one who previously switched it off with the same account. Either way, owners determine whether members have access to the feature, which is Claude's memory.